**How a stateless MCP server obtains a client's roots**

When a Model Context Protocol server needs the client's roots, it asks for them on demand rather than tracking them over time. The required path is `ListRootsRequest` sent via MRTR (see SEP-2322), the mechanism that carries server-initiated requests within the scope of a client request. Since the roots are retrieved whenever they are needed, the client has nothing to announce when they change. For these reasons SEP-2575 (created 2025-06-18) drops the top-level `roots/list` RPC and the `notifications/roots/list_changed` notification. The current specification, not this finalized proposal, decides present-day behavior.